Deleting a project in Claude removes more than the project itself: the conversations inside it and its project memory go too. Otherwise, a conversation stays until the member removes it. The removal completes in the background, and there are two exceptions, since Anthropic may keep content that its trust and safety systems flagged or that the law requires it to retain. These are the retention and deletion rules for the unified Claude experience, the combined chat and Cowork mode on Team plans.